Marcus chairs a middle school science department. His colleagues have heard advice about prompting AI, but they want to watch a teacher actually do it, and he has only a short slot in the next meeting.

A 10-minute video titled "Creating high quality AI outputs", in Claude Academy's "AI Fluency for K-12 Educators" course, fits that slot. It follows Ms. Okafor, a 7th grade science teacher, as she uses AI to draft a differentiated informational text for a wide range of readers. She then applies her content expertise to evaluate and revise what the AI produced.

The video walks through the Description-Discernment loop, the cycle of describing what is wanted, judging the response and describing again. Marcus's team would see how specific context, iterative feedback and pedagogical judgment turn a generic AI draft into something that fits a real classroom.